**Case study: a tutoring app outgrows its Claude API setup**

A small team builds a tutoring agent on the Claude API. Its path illustrates which levers control throughput and which control cost.

**Prototype.** The team begins on the Start tier, whose entry-level rate limits are meant for getting started. Rate limits cap how many requests an account can make, and they vary by usage tier.

**First schools sign up.** On the Build tier, the app has the increased limits intended for growing applications. Spending climbs too, so the team begins monitoring token consumption and finds that the same curriculum text accompanies every request. Prompt caching lowers the cost of that repeated context. Weekly progress reports aren't time-sensitive, so they move to the Batch API.

**Production.** The Scale tier provides the highest standard limits. The per-token price has not changed along the way, since Start, Build and Scale all pay the published model prices.

**Past the ceiling.** Exam season threatens to exceed Scale's limits. No higher standard tier exists, so the next step is Anthropic's sales team, reachable at sales@anthropic.com or through the Claude Console's contact-sales option. Enterprise customers can discuss four things there: custom rate limits, volume discounts, dedicated support and custom terms. The team treats a volume discount as a possibility, because such discounts might be available for high-volume users and each is negotiated individually. A university partner planning its own study of the app asks separately about academic and research discounts, which might also be available.